**Letting members opt out of an organization-wide skill or plugin in Claude**

Should members be able to switch off a skill or plugin that was added for everyone? On Claude Team and Enterprise plans, an Owner answers that when setting **Default access** on the published copy. If people may turn it off, the choice is **Added by default**. If it has to stay on, the choice is **Required**. Settings with a single **Plugins & skills** page offer **Installed by default** alongside **Required**.